Three people are joining a food-truck locator project: a copywriter who only tries prompts, a backend programmer who creates credentials for services, and a finance partner who updates payment details. The lead wants each to get just enough access.

Claude Console organizations offer organization-level roles that map onto these jobs:

- The copywriter gets `user`, which can use playground and nothing more.
- The programmer gets `developer`, which can use playground and manage API keys.
- The finance partner gets `billing`, which can use playground and manage billing details.

If someone needs Claude Code, the role is `claude_code_user`, which can use playground and Claude Code. The fifth role, `admin`, holds all of these permissions and manages users.

This mapping applies to Claude Console only. A Claude Enterprise organization has a different set of roles, including owners and a primary owner.